The activation phase, in the plugin-structure skill's `component-patterns.md` reference, covers what happens when Claude Code plugin components are actually used. Commands and agents activate in different ways. For a command, the user types a slash command, Claude Code looks it up, and then executes it. For an agent, a task arrives, Claude Code evaluates capabilities, and it selects an agent.